**I've been wondering how to wrap up a long Claude Code prompt and tell it what code quality I expect. How does Anthropic's user-management example handle that?**

The sample REST API prompt in Anthropic's guide "Scaling agentic coding across your organization" ends with a list of development standards and a final request. The standards are ESLint configuration with consistent code style, proper error handling throughout the application, comprehensive logging for debugging, clear code comments and documentation, and a Git-ready project with a proper `.gitignore`.

Its last sentence reads: "Please implement this as a production-ready API that follows Node.js and REST API best practices, with emphasis on security, maintainability, and comprehensive testing."